**Is there an Anthropic course that goes past the MCP basics?**

*I've built a simple MCP server and want the next level. Does Anthropic teach anything more advanced, and how is it laid out?*

Claude Academy has a course for this, titled "Model Context Protocol: Advanced Topics". MCP is short for Model Context Protocol, an open standard. The course is divided into three parts, listed in this order:

1. "Core MCP features"
2. "Transports and communication"
3. "Assessment and next steps"

The first part takes up sampling, notifications and roots. Message types and the STDIO and StreamableHTTP transports fill the second. The third is where you find the quiz and the completion badge.